**Q: Can a Claude Managed Agents workflow loop, or is it a straight pipeline? I'd like a draft reworked until it's good enough.**

It can loop and it can branch. In Claude Managed Agents (beta), a workflow is a program that an agent writes to run many agents, and it can be divided into named stages called phases. Within a phase, the program is able to repeat work and to pick its next step based on what an agent returned.

Your case fits: the program can have the draft revised again and again until a review passes or until a set number of rounds has been spent. Since the session's agent writes the workflow for the work that you describe, include the revise-and-review pattern in your description.